Priya maintains a Java chatbot at a logistics firm, and a partner team has just rebuilt its tool server so that it accepts only the newest protocol revision, 2026-07-28. Her client, modeled on the Java quickstart for the Model Context Protocol (MCP), cannot connect to it, although it still talks to her older servers.

The cause is a version mismatch. The Java MCP client quickstart uses MCP protocol version 2025-11-25, which is the version supported by the latest stable release of the MCP Java SDK. Such a client connects to any server that accepts 2025-11-25, but not to a server that accepts only 2026-07-28. Before pairing this Java client with a server, Priya should check which protocol versions the server accepts, and she can use it with the partner's server only if 2025-11-25 is among them.